`/anthropic/v1/memory_stores/{memory_store_id}/memories` is the path for the memories inside one memory store, in the beta Memory Stores API of Claude Managed Agents for Amazon Bedrock. Sending POST to it creates a memory, and sending GET to it lists the store's memories. The `{memory_store_id}` placeholder identifies which store the request concerns.

```
POST /anthropic/v1/memory_stores/{memory_store_id}/memories    # Create a Memory
GET  /anthropic/v1/memory_stores/{memory_store_id}/memories    # List Memories
```